With `inferenceIdpAuthFlow` set to `browser`, Claude Desktop on third-party (3P) runs the identity-provider sign-in in the system browser, and the identity provider needs a registered redirect URI, the address to which it returns the user after sign-in. Register `http://127.0.0.1:<port>/callback` with the provider. Microsoft Entra is the exception in form: there the URI to register is `http://127.0.0.1/callback`, with no port. The key has existed since version 2.7032.0, and `browser` is its default.